**Replacing a credential after `credential_already_exists`**

`credential_already_exists` (status `409`) from the Claude Tag API, a beta for Claude Enterprise organizations only, reports a Bundle credential with the same hosts and path prefixes as yours. If yours should replace it, compare their types.

- **Same type:** Update the existing credential with your secret and settings, sending `null` for each unused optional field. If you were updating a different credential, you can delete that one.
- **Different type:** Delete the existing credential and resend your request. The deletion can't be undone, and the resent request can still fail with another error.